**Slack changes for Claude Tag on December 1, 2026**

In Slack workspaces with no Claude Tag connection, the earlier Claude in Slack app stopped giving its remaining answers as of Claude Code 2.1.334 (December 1, 2026). Pro and Max accounts were included, and a notice replaced the answer for most people. For admins who want the access bundles of one Slack workspace or channel shared with others, that version added an item to the menu on those pages in Claude Tag admin settings, labeled "Copy settings to…".